**`speed` set to `"fast"` after the server withdraws support**

An agent's `speed` value of `"fast"` (`Speed` in C# and Go) requests fast mode in self-hosted Claude Managed Agents, but it stops having an effect once the server no longer accepts fast mode for the agent's model. Changing inference providers is one way this happens. Agents that already have the setting are not rejected: they run at standard speed, and no error is returned.